**I assumed `$.theme.set` merges, so I set sound first and the color scheme in a second call. The sound disappears. What did I get wrong?**

The second call dropped it. In the Claude Desktop app's Code tab, a Claude Code mod's theme sound goes away whenever any mod makes a later `$.theme.set` call that lacks `sound`, or calls `$.theme.clear()`. The speaker button goes with it, unless the app is showing the button for a clip played through `$.audio.play`. Send `sound` along with the rest of the theme in one call:

```javascript
await $.theme.set({ overrideColorScheme: 'dark', sound })
```

Other mods count as well, so turn off any other mod that sets a theme. `sound` requires Claude Code v2.1.329 or later in the Code tab.